**`ConfigScope` (TypeScript Agent SDK)**

`ConfigScope` is a string-literal union in the Claude Agent SDK for TypeScript, the package installed as `@anthropic-ai/claude-agent-sdk`. A value of this type must be exactly one of three lowercase strings: `"local"`, `"user"` or `"project"`. No other string belongs to the type, as its complete definition shows.

```typescript
type ConfigScope = "local" | "user" | "project";
```